**Q: Thinking summaries on Claude Opus 5.6: when does the text show up?**

At the end of the thinking block. With the thinking setting `display: "summarized"`, which asks the Claude API for a summary of the model's reasoning, Claude Opus 5.6 delivers the summary text only when that thinking block ends. Claude Sonnet 5.6 behaves the same way.

In practice, an interface that shows the summary has no text to display while the block is still in progress. That gap is expected on both 5.6 models and doesn't point to a bug in your client. Show a placeholder or loading state during it, then fill in the summary when the block finishes.